The morning after a Windows rollout, a service desk analyst hears from user after user that Claude Desktop shows a small window after sign-in, asking them to allow an address from their organization. The administrator had deployed a registry file produced by the app itself without reading it.

One cause is the hive that the file names. Before deploying a `.reg` file from the **Export** menu of Claude Desktop's configuration window, the administrator should check that the line in square brackets names `HKEY_LOCAL_MACHINE`, and change it if it does not:

```text
[HKEY_LOCAL_MACHINE\SOFTWARE\Policies\Claude]
```

When the values sit under `HKEY_CURRENT_USER`, the app asks each user to allow the gateway address after sign-in. That address is the one that Claude for Government sends the app to use for model inference.